Claude is still on in an unapproved Slack channel even though the owner turned off "Enable Claude Tag in Slack". The channel or its workspace may store its own `enabled: true`. Restricting Claude Tag therefore includes an audit of all channels and workspaces, removing that value from workspaces and unapproved channels. For a channel, the Python call to the beta Claude Tag API (Claude Enterprise organizations only) sends `None`:

```python
client = anthropic.Anthropic()

client.beta.organization.claude_tag.slack_channels.update(
    "slch_011CZkZmRt4vNq8sHbYw2KdX",
    settings={"enabled": None},
)
```